**Q: Laptop lids close and terminals crash. How often should a `/claude-api hillclimb` loop write its progress to disk?**

Once per round, as each round finishes. Hill-climbing here means running a fixed eval against a Claude-powered app, changing something, and running the eval again, and a loop of many rounds can be cut off at any point. If state is written only when the whole loop ends, an interruption takes the record of every finished round with it. With a write after every round, a fresh session reads `_state.json` and the per-round `vN/` directories and continues from exactly the point where the previous session stopped.